Anthropic's guide "Using LLMs to secure source code" describes a ladder of four checks for validating a security patch, starting with the cheapest:

1. Build: the patch compiles and the new tests pass.
2. Try to reproduce: the original proof of concept (PoC) should stop working, which catches ineffective patches.
3. Check for regressions: the original test suite still passes, which catches broken or over-restrictive patches.
4. Re-attack: a fresh discovery agent, a model that hunts for vulnerabilities, runs an adversarial check, which catches incomplete patches.